**`mcp_server_managed_auth_updated`**

`mcp_server_managed_auth_updated` appears in the Claude Compliance API feed (`GET /v1/compliance/activities`) when an MCP server's enterprise managed authorization (auto-connect) settings are set, changed or cleared. This includes settings supplied while the server was being added or edited. Fields without a `previous_` prefix describe the settings after the change and are null if the server ends up with no managed authorization settings. Fields starting with `previous_` describe the settings before it and are null if there were none, which is always true for a newly added server.